**`mount_path` directories in self-hosted Managed Agents**

`mount_path` (`mountPath` in Java and PHP, `MountPath` in C# and Go) is the directory where a memory store lands, for example `/mnt/memory/user-preferences`. In a self-hosted Claude Managed Agents environment (beta, Claude API), your worker creates this directory when it claims a session and removes it when it finishes with that session. Leave its creation to the worker. If anything is already at that path, even an empty directory, the worker fails the work item.